Claude for Foundation Models, the beta Swift package that makes Claude usable in Apple's Foundation Models framework, requires Xcode 27 (beta). It also requires iOS 27, macOS 27, visionOS 27, or watchOS 27, all of which are in beta. Those are the operating system releases in which the Foundation Models framework supports server-side language models.